**Worked Example: A Catalog Session with the Atlan Plugin**

Consider an analyst who has just installed the Atlan data catalog plugin for Claude Code. The session below uses the sample prompts from the plugin's marketplace listing and matches each one to a capability.

The analyst begins by running `/mcp` in Claude Code. A login flow opens in the browser, and the analyst authenticates there.

1. **Finding assets.** The first request is "Search for all tables related to customer revenue". It names a topic and no particular table, which suits the plugin's semantic search across the catalog.
2. **Tracing origins.** Next comes "Show me the upstream lineage for the orders_fact table". Lineage traversal works in two directions: upstream toward the sources of an asset's data, and downstream toward the assets that depend on it.
3. **Changing an asset's record.** The analyst writes "Set the certification status of the payments table to VERIFIED". Updating asset metadata is one of the plugin's core capabilities.
4. **Defining vocabulary.** "Create a glossary term called 'Monthly Active Users' with a definition" draws on glossary management, which spans glossaries, terms and categories.
5. **Browsing the data mesh.** "List all data products in the Finance domain" involves both objects that the plugin's data mesh operations cover, domains and data products.
6. **Adding a check.** The session ends with "Create a data quality rule to check for null values in the email column".

Apart from the `/mcp` command, every step is a natural language prompt.